**`claude_survey_created`**

`claude_survey_created` is a Claude compliance activity, returned by `GET /v1/compliance/activities`, recording that an organization admin launched an in-app survey to its chosen audience. The survey opens either immediately or at a scheduled start time. The boolean field `all_members` says whether it was opened to every member of the organization. When `all_members` is false, the survey was opened to members who, at launch, were in any of the selected groups, departments or cost centers.